`inference_data_privacy` on `anthropic_beta_workspace` is how the Anthropic Terraform provider attaches External Storage to a workspace. External Storage, represented by `anthropic_beta_external_storage`, is a bucket in an organization's own cloud account. Attaching it is the step needed to use it, since Anthropic writes inference data to the bucket from each workspace the storage is attached to.